**Limits checked, retried later, still 404 everywhere**

You have compared your Safety Cases API requests with the limits on message reads, waited, and tried again, yet each request for a flagged message still gets a 404. The next contact is your Anthropic account team. Ask them whether your organization has lost Anthropic's approval to turn off Anthropic Human Review, and whether Anthropic has turned on message reads for the organization at all.